An insurance company's platform team wrote a script that predicts whether Claude's requests from Slack will pass and with which credential. It takes the first matching rule by scope, and some of its predictions are wrong.

The script models the order of precedence for Claude Tag domain entries (allow and block rules in Bundles; the API is in beta for Claude Enterprise organizations). In Anthropic-hosted environments, Agent Proxy checks channel, workspace, Slack defaults and wider levels in turn. Three exceptions need handling:

- When an allow entry passes a request, a matching credential from a wider level is usually still applied.
- An entry whose `read_only` field is `true` can carry its own priority, which the API does not reveal.
- A channel set to channel-only access has no use of credentials from its workspace or any wider level.

The script can mark predictions that involve read-only entries as uncertain.